`CU_CONFIG` and `CU_<FIELD_NAME>` are the two routes for overriding a `Config` field in Anthropic's computer-use-best-practices quickstart (claude-quickstarts repository) without editing `constants.py`. `CU_CONFIG` points at a TOML file, made by copying `config.example.toml` and setting the wanted fields. `CU_<FIELD_NAME>=value` sets one field; such variables layer on top of the TOML file and win over it. Either kind can be placed in `.env` or in the shell.

```bash
CU_ENABLE_BROWSER_USE_TOOLS=false CU_JPEG_QUALITY=85 \
  python -m computer_use "open Notes and type hello"
```